**Replay: recovering an async tool result after `thread_not_found`**

A replay resends the full conversation from your own copy in a new create request. It is the recovery when a continue request on a message thread (Claude Messages API beta) carries an async tool result and gets a 404 `thread_not_found`. Include the result in the replay. A create request accepts every result that a request without `thread` accepts.

```python
reply = client.beta.messages.create(
    model="claude-opus-5-6", max_tokens=16000,
    system=SYSTEM, tools=tools,
    messages=history + new_messages,  # new_messages holds the result
    thread={"type": "create"},
    betas=["message-threads-2026-08-12"],
)
```

In this Python SDK call, `history` is your stored conversation, and `SYSTEM` and `tools` are your system prompt and tool list.